People on Claude Free, Pro, Max or Ultra cannot receive `anthropic_access` events, the audit records of Anthropic staff viewing content, because consumer plans are ineligible. Content from Claude for Work and from Claude for Enterprise (claude.ai seats) is outside the scope of those records too. The feature that leaves out these products is Access Transparency, which delivers its events for covered surfaces through the Compliance API.